**Q: How does the clinical-trial-protocol skill record progress after the foundation step?**

Through status fields in `waypoints/02_protocol_metadata.json`, the metadata file that Step 2 (Protocol Foundation) of the anthropics/healthcare skill instructs Claude to write. The progress portion reads:

```json
{
  "protocol_status": "foundation_complete",
  "step_2_status": "completed",
  "step_3_status": "pending",
  "step_4_status": "pending",
  "sections_completed": [1, 2, 3, 4, 5, 6],
  "sections_pending": [7, 8, 9, 10, 11, 12]
}
```

So at the end of Step 2 the overall status is "foundation_complete", Step 2 is marked completed, and Steps 3 and 4 are still pending. Half of the twelve protocol sections are done: Sections 1 through 6 are listed as completed, while Sections 7 through 12 remain to be written.